**Q: Our HR lead wants to try the policy-drafting skill from Anthropic's employment-legal plugin next week. What should she have figured out beforehand so the first step goes quickly?**

The first step of the `policy-drafting` workflow, in the anthropics/claude-for-legal repository, is scoping, and it has Claude establish three things:

- **What the policy is for**, such as remote work, parental leave or social media.
- **Why it is needed now**: a legal requirement, an incident, growth or a gap that someone noticed.
- **Whom it applies to**: all employees, certain roles or certain locations.

If she arrives with an answer to each of those, the scope is set and the skill can move on to its jurisdictional scan.